A component in the email-agent demo's chat interface is designed to re-render on its own whenever the data behind it changes. The mechanism is a WebSocket broadcast that carries each update to every connected client. Storage and access use different channels: the data sits in a database and is reached through HTTP endpoints. This is how the UI State and Components Specification, in the anthropics/claude-agent-sdk-demos repository, handles persistence and real-time sync of UI state.